A Claude break reminder appears when the user reaches the amount of daily time with Claude that they chose in settings. At that point the user has three options: stop, snooze the reminder, or dismiss it and keep going. Because the reminder is not a hard lock, continuing is always possible. Break reminders are in beta on the Free, Pro, Max, and Ultra plans.